Retaining data is acceptable as long as reviews serve only to investigate the most serious flagged cases, one Claude Fable 5 customer told Anthropic in August 2026. He could see no alternative means for Anthropic to learn what had been asked and where a classifier might have gone wrong, so he judged it a fair tradeoff for access to frontier intelligence, even though his company's stated preference is zero data retention. The position belongs to Vladislav Tankov, CTO at JetBrains.